**Q: What are the ways to set up a Zoom Meeting SDK for Web project? I'd like to skip build tools if I can.**

The Meeting SDK web reference in the partner-built Zoom plugin for Claude lists three implementation approaches:

| Approach | Technology | Port | View |
|---|---|---|---|
| Components | React + TypeScript + Vite | 3000 | Component |
| Local | React + Webpack + NPM | 9999 | Client |
| CDN | Vanilla JS + CDN | 9999 | Client |

CDN is the one for you, since it is simple and needs no build tools. It uses Client View, the full-page Zoom meeting experience. Components uses Component View, the embeddable UI components, and is best for a modern, flexible integration. Local is best for a traditional npm-based setup.